**My database lookup tool timed out, so I logged the exception and moved on. Is logging enough in Claude Managed Agents?** *C# client.*

It isn't, because the agent should be told about the failure too. With Claude Managed Agents (beta), a custom tool that throws still gets a result event. Catch the exception and send a `BetaManagedAgentsUserCustomToolResultEventParams` that carries the call's ID, sets `IsError = true` and describes the problem. The agent reads that text.

```csharp
catch (Exception ex)
{
    await client.Beta.Sessions.Events.Send(session.ID, new()
    {
        Events =
        [
            new BetaManagedAgentsUserCustomToolResultEventParams
            {
                CustomToolUseID = call.ID,
                Content = [new BetaManagedAgentsTextBlock { Text = $"{call.Name} failed: {ex.Message}" }],
                IsError = true,
            },
        ],
    });
}
```

`call` is the `BetaManagedAgentsAgentCustomToolUseEvent` that you were executing.